# Troubleshooting the ZDR eligibility list requests on the Claude API

Platforms that offer zero data retention (ZDR) to their customers (end customers) fetch Anthropic's eligibility list in two beta requests. In the Python SDK, `client.beta.user_profiles.eligibility_lists.list` finds the newest version for the `efs_edc_20261119` policy, and `client.beta.user_profiles.eligibility_lists.download` retrieves that version's CSV by ID. The SDK and the CLI send the required `platform-efs-attestation-2026-11-05` beta themselves.

**Listing versions returns 404.** Confirm that your company has accepted the Platform Zero Data Retention terms. Next, confirm that the credential belongs to the organization that serves your end customers. Access can take a few minutes. If the error persists, ask your account team. One arrangement makes this 404 normal: when your end customers apply to Anthropic directly, you don't get the list.

**Listing succeeds, but `data` is empty.** Raise it with your account team.

**Downloading returns 404.** Look up the newest version again and download with the ID from that response.

**Downloading returns 429.** Your organization went past its limit of five downloads a minute. Wait 60 seconds.

**Either request returns 403.** The credential doesn't have the role these requests need, which is the developer role or higher.

**Either request returns 503.** Send the request again.

**The saved file doesn't match its metadata.** The listing response describes each version's file in a `file` object with `size_bytes` and `sha256`. When the size or the SHA-256 hash of your copy disagrees with those values, don't use it. Download the complete file again.